Knitting charts are grids of tiny symbols, and in the shrunken screen captures that a pattern designer's agent receives, one stitch mark looks like the next. The designer needs a way to give the agent a sharp view of one corner of the chart.

The `zoom` member of Claude's `computer_toolset_20260801` computer use toolset does this. Its `region` input is `[x0, y0, x1, y1]`, the top-left and bottom-right corners. The application captures only that area at full resolution and returns it scaled to fit its usual screenshot dimensions, aspect ratio preserved, so small text and dense UI become legible.

All members, `zoom` included, are enabled by default. If the designer's environment can't produce such images, leaving `zoom` on and returning errors is the wrong approach. The toolset entry's `configs` parameter, which holds per-member settings, withholds it:

```json
{
  "type": "computer_toolset_20260801",
  "configs": { "zoom": { "enabled": false } }
}
```